The DNS record is repaired, yet traces from a ferry operator's timetable assistant still aren't flowing. The hostname had been broken for more than a day, and Claude stopped sending.

When the Claude API disables an OpenTelemetry destination (an OTLP endpoint that receives its spans), someone has to enable it again after the cause is fixed. An organization admin does this in the Claude Console:

1. Open the OpenTelemetry settings page with the **Workspace** filter showing **All**.
2. Click the destination.
3. Click **Send test** to check the fix.
4. Click **Enable**.

Export starts again within about a minute. The **Delivery** column can keep showing **Failing** with the old error until the next delivery, so a stale message right after enabling doesn't mean that the fix failed. Spans dropped while the destination was disabled aren't sent afterward.